**This partner profile is already linked to a different organization** is what Anthropic's Verification Portal says when an end customer tries to link a user profile that another Anthropic organization already holds. A profile links to one organization, so the portal doesn't make the link. An admin or owner of the organization that currently has it can unlink it under **Linked accounts**. You then create a new enrollment link and send it to the end customer.